**Test plan: simulated failures for a Safety Cases API client**

These cases exercise a client that sends message reads, which are Safety Cases API requests to read a flagged message. Simulate each response and check how the client reacts.

| Simulated response | Expected behavior |
|---|---|
| 400, `error.details.error_code` is `cmek_key_disabled` | Reports that the customer-managed key refused the read |
| 400, code is `storage_bucket_unreadable` | Reports that your bucket refused the read |
| 400, code is `customer_storage_refusal_unattributed` | Asks an operator to inspect key and bucket, since Anthropic can't tell which one refused |
| One 429 or 503 | Schedules a later retry |
| Repeated 503 in a workspace with a customer-managed key | Asks an operator to check that key |
| `details.content` is `null` | Records `details.content_unavailable_reason.type` without crashing |

For the three 400 cases, the operator message should say to fix the cause, try again, and contact the Anthropic account team if the error persists.

Run the null-content case with both reason values. `not_captured` means that no copy was stored, and `stored_copy_unavailable` means that Anthropic can't return the stored copy. Add a variant in which `details.model` is `null` as well, because it can be.

Clients that run on Claude Platform on AWS or Claude Models on Google Cloud (Anthropic managed) need two more tests. The first confirms that the client keeps message reads within their rate limit. The second covers a flagged message with no stored copy, which can produce either a 404 error or a response with no content on these platforms. Simulate both outcomes so that the client doesn't assume only one of them.